**Q: Debugging the `openshell/` demo in anthropics/claude-quickstarts on a Linux box. Where are the OpenShell gateway's log and settings?**

A: The `openshell/` self-hosted sandbox demo runs each session in an NVIDIA OpenShell sandbox and needs an OpenShell gateway that answers. On Linux, read the gateway's log with `journalctl`:

```sh
journalctl --user -u openshell-gateway
```

The gateway's config file is `~/.config/openshell/gateway.toml`. It opens with these two lines:

```toml
[openshell]
version = 2
```

Other settings go in that same file; for example, `compute_driver = "docker"` under `[openshell.gateway]` pins the compute driver. If a change calls for restarting the gateway, do it when no session is live, since a restart stops every running sandbox.